**One bad answer sinks the whole batch**

To save on HTTP calls, a developer of a restaurant menu pricing tool bundles ten supplier price lookups into a single reply. Now and then the reply is refused, and all ten answers go undelivered.

The lookups are custom tool calls from the threads of a workflow run in Claude Managed Agents (beta), a background program that runs many agents. When the server refuses one event in a request, it refuses the whole request. A late result for an archived thread, for example, can return 400. Each tool result therefore belongs in a request of its own. In Python, where `finished` holds pairs of call event and result text:

```python
for event, result in finished:
    try:
        client.beta.sessions.events.send(
            session_id,
            events=[
                {
                    "type": "user.custom_tool_result",
                    "custom_tool_use_id": event.id,
                    "content": [{"type": "text", "text": result}],
                },
            ],
        )
    except anthropic.BadRequestError as error:
        print(f"Answer to {event.name} refused: {error.message}")
```

A refusal now affects only one lookup.